Five sections make up the document that reviewers read at the end of a trade study and that has to be defended once the review is over: Recommendation, Reasoning, Sensitivity finding, Ruled-out options and Residual risks. Together they cover the pick, the grounds for it, how it responds to changed weightings, the cause of each rejection and the risk that remains. This document is the decision memo of the trade-study-report skill, one of the skills in the Claude for Manufacturing plugin.